**Q: We run a parent organization with several linked ones. Can a single key check connector roles in a child org?**

It can, if it is the right kind of key. The List Connector RBAC Roles endpoint (beta Connectors API, Claude Enterprise only) has an optional `organization_id` query parameter. A `read:compliance_org_data` or `read:org_audit` key created for all of a parent organization's linked organizations can set it to a child of that parent, and the endpoint then reads that child instead of the organization where the key was created. Give the child's UUID or its `org_`-prefixed ID.

Any other key may pass only its own organization's ID. For a key that has no organization of its own, `organization_id` is mandatory on every request. The `read:compliance_org_data` scope works only while the Compliance API is enabled.